A game studio's coding agent runs on Claude Opus 4.6. Asked where a function is defined, it launches subagents (helper agents that take delegated work) to explore the repository, though one grep call would answer sooner.

Claude Opus 4.6 leans strongly toward subagents and may spawn them where a direct approach is enough. Claude Opus 5 also delegates more readily than earlier models. Anthropic's remedy for excessive use is explicit prompt guidance, such as this sample:

```text
Use subagents when tasks can run in parallel, require isolated context, or involve
independent workstreams that don't need to share state. For simple tasks, sequential
operations, single-file edits, or tasks where you need to maintain context across steps,
work directly rather than delegating.
```

With that added, a function lookup falls under simple work to do directly, while independent workstreams remain candidates for delegation.